**Managed Agents sessions: is prompt caching included, or does all that repeated history get processed from scratch?**

It's included. Prompt caching is a built-in feature of Claude Managed Agents sessions, the stateful interactions you create at `/v1/sessions` against a pre-created agent. Historical tokens that repeat are cached, and that brings two benefits: less processing time and lower cost.

What gets cached is the repeated historical content of the session. Don't confuse this with context compaction, another built-in feature with a different job. Compaction condenses session history when the session approaches maximum context so the interaction can continue, while caching makes repeated tokens quicker and cheaper to process.